When a privacy policy declares "we use analytics cookies" while the cookie banner offers "strictly necessary only," the two contradict each other. The conflict arises because a consent management platform (CMP) makes its own promises about which cookie categories are used and for what purposes. Enforcement over misconfigured CMPs has come from both the FTC and EU data protection authorities, according to policy-monitor, the privacy-legal plugin skill in anthropics/claude-for-legal that uses this example.